**Troubleshooting: a request with a user profile ID is rejected**

**Symptom.** A request carrying the `anthropic-user-profile-id` header, which names the end customer's user profile by its `uprof_` ID, returns a `400` error of type `invalid_request_error`.

**Where this applies.** Four platforms validate the ID on each request and fail this way: the Claude API, Claude Platform on AWS, Claude Models on Google Cloud (Anthropic managed), and Microsoft Foundry deployments hosted on Anthropic.

**Causes to check**

1. *The ID is malformed.* Confirm that you sent the `uprof_` value returned at creation and not your own customer identifier.
2. *The organizations differ (outside Microsoft Foundry).* The request came from one organization and the profile from another. Owning both doesn't avoid the failure: a profile created in your Claude API organization fails on a request from your Claude Platform on AWS organization. Ask your Anthropic account team to have one organization share its profiles with the other.
3. *A link is missing (Microsoft Foundry, hosted on Anthropic).* The organization holding your Foundry resource isn't linked to the organization that created the profile.

These are typical causes, and the list isn't exhaustive.

**A related rejection.** If someone set `user_profile_id` on the workspace through Create Workspace or Update Workspace, that workspace accepts inference only with the attached profile's ID. A different ID or a missing one is refused.

**Variant: the batch was created, but every request errored.** With Message Batches, an ID problem can surface late. Unless the workspace has a profile attached, batch creation looks only at the ID's format. A well-formed ID from the wrong organization therefore produces a batch in which each result is `errored` and contains an `invalid_request_error`. Work through causes 2 and 3 for that ID.